`go install` fetches `axt-verify`, Anthropic's open-source verifier for the Access Transparency transparency log (beta), and needs Go 1.27 or newer. After installing, export your Compliance Access Key and schedule the `run` command, substituting your own organization UUID from the Claude Console:

```bash
go install github.com/anthropics/axt-verify/cmd/axt-verify@latest

export ANTHROPIC_COMPLIANCE_ACCESS_KEY="<your Compliance Access Key>"
axt-verify --org 25f6429a-3293-49bf-afed-cb312911554b \
  --state /var/lib/axt-verify/25f6429a-3293-49bf-afed-cb312911554b.state \
  run
```

The key is read from that environment variable alone. No flag accepts it, and the tool does not load it from a file.